If the option to sign in with a Team or Enterprise account is missing from Claude Code, the remedy is to update the tool. Begin by ending the active session fully:

```
/logout
```

Finish by restarting the terminal completely, which is needed for the change to take effect, then starting `claude` and choosing the right account. Between the logout and the restart comes the update command itself:

```
claude update
```